# Troubleshooting the unified Claude experience (Claude Enterprise)

These entries cover Chat and Cowork unified, the setting that merges Chat and Cowork into one Claude experience.

**We have Cowork turned off. Does that block the unified experience?**
No. Cowork and Cowork in the cloud don't need to be on. The actual requirements are Chat plus Cloud code execution and file creation, so check those two.

**A member can share some conversations but not one where Claude built a file.**
Conversations containing agentic work, such as running code or creating files, have a stricter rule. Share chats and Share cloud sessions must both be on before they can be shared.

**A scheduled task that reads a local folder did not complete.**
Most scheduled tasks keep running unchanged after the switch. The exception is a task that uses files or tools on a member's computer: the computer has to be on, with the Claude desktop app open. Also review Computer access and Trusted Devices. Those settings control whether web, mobile, and scheduled tasks can use a linked computer, and they require members to verify each new device.

**A member is looking for a session on another device.**
Session history carries over, but a session that ran locally stays on the computer that ran it.

**Yesterday's activity is missing from the dashboard.**
Look under Analytics > Chat and Cowork unified, and allow up to two days for new activity to appear. API integrations need no new credentials, because existing keys work with the Compliance, Analytics, Cost and Usage, and Admin APIs.